To remove the file copies that Claude fetched for a task, delete the session; the copies are deleted with it, per Anthropic's data retention practices. Those copies exist because Claude Cowork in the cloud brings over only the individual file that a task needs, while the folder itself remains on the computer. Use of conversations to improve Claude is governed by a setting under Settings > Privacy named "Help improve our AI models."